A QA tester has been asked to get familiar with Zoom's API before a release. She doesn't want to write a program yet; she wants to browse requests and try them interactively in a tool.

The partner-built Zoom plugin's OpenAPI reference, in the anthropics/knowledge-work-plugins repository, notes that Zoom provides a Postman collection for interactive API exploration. Importing it takes three steps. She opens Postman, clicks Import, and enters this URL:

```
https://www.postman.com/zoom-developer/zoom-developer-api
```

The reference also links a page for the collection at https://marketplace.zoom.us/docs/api-reference/postman. The collection is listed separately from Zoom's OpenAPI specs, which are deprecated Swagger 2.0 files meant for client generation and tooling, so she does not need to download a spec or run a code generator to start exploring.